**My RAG eval looks great after 10 questions. Can I stop there and trust the numbers?**

The recorded Level 3 retrieval run in the Claude Cookbook's "Retrieval augmented generation" (RAG) guide from July 2024 is a reason for caution. After 10 of its 100 questions, the running averages were precision 0.50, recall 0.80 and MRR (Mean Reciprocal Rank) 1.00. By question 50 all three had fallen, to 0.44, 0.70 and 0.88.

```
Processed 10/100 items. Current Avg Precision: 0.5000, Avg Recall: 0.8000, Avg MRR: 1.0000
Processed 50/100 items. Current Avg Precision: 0.4400, Avg Recall: 0.7033, Avg MRR: 0.8800
```

The early partial results were higher than the later ones. That run used older models, Claude 3 Haiku for generation and Claude 3.5 Sonnet as the judge, so expect different absolute values on current models.